**Can I validate project IDs by checking for `claude_proj_`?**

*My script drops any ID from the Claude Compliance API that doesn't start with `claude_proj_`. I was also going to use the prefix to tell project types apart. Reasonable?*

No, that check will discard valid projects. The `id` that `GET /v1/compliance/apps/projects/{project_id}` returns is opaque, meaning you shouldn't read anything from its structure. More than one prefix is in use, including `claude_proj_` and `chan_`. Compare identifiers as whole strings whenever you match or deduplicate them.

To learn what kind of project you have, read the boolean `is_coordinated` in the same response. True means the project's conversations are remote sessions, and false means they are chats.